**How to Write a Virtual Microphone Class for the Zoom Video SDK on Windows**

These steps follow "Send Raw Audio", an example with full C++ code in `partner-built/zoom-plugin` of Anthropic's knowledge-work-plugins GitHub repository. The official sample it cites is `VSDK_sendRawAudio` in Zoom's videosdk-windows-rawdata-sample repository.

**1. Declare the class.** Include the SDK interface header, apply the namespace macro, inherit from `IZoomVideoSDKVirtualAudioMic` and override its four callbacks.

```cpp
#include "zoom_video_sdk_interface.h"

USING_ZOOM_VIDEO_SDK_NAMESPACE

class VirtualMic : public IZoomVideoSDKVirtualAudioMic {
public:
    void SetAudioFile(const std::string& pcmFile);

    void onMicInitialize(IZoomVideoSDKAudioSender* sender) override;
    void onMicStartSend() override;
    void onMicStopSend() override;
    void onMicUninitialized() override;
    // private members omitted
};
```

**2. Start a sending thread.** In `onMicStartSend()`, open the PCM file with `std::ios::binary` if a file name was given. Then set `m_sending`, a `std::atomic<bool>`, and start the loop:

```cpp
m_sending = true;
m_sendThread = std::thread(&VirtualMic::SendLoop, this);
```

**3. Choose the audio inside the loop.** Read from the file named through `SetAudioFile()` while its stream is open and good. After a read that returns no data, call `clear()` and `seekg(0)` on the stream to play the file again from the start. Without an open, good stream, the example falls back to a 440 Hz sine wave, which is A4.

**4. Shut the thread down.** `onMicStopSend()` runs the lines below and afterwards closes the file if it is open. The destructor contains the same lines.

```cpp
m_sending = false;
if (m_sendThread.joinable()) {
    m_sendThread.join();
}
```